**Q: I'm in-house counsel. I ran `/commercial-legal:matter-workspace` and was told workspaces are off. I assume my install of the plugin is broken?**

No, that is the expected state for an in-house practice with one client. The `matter-workspace` skill in the commercial-legal plugin (from Anthropic's claude-for-legal repository) tells Claude to begin by reading `~/.claude/plugins/config/claude-for-legal/commercial-legal/CLAUDE.md` and checking its `## Matter workspaces` section. If `Enabled` is `✗`, the skill does not run. Claude is instructed not to raise an error and to explain that the plugin works from practice-level context automatically. For someone who does work across multiple clients, Claude is to suggest re-running the setup interview and selecting a private-practice setting:

```
/commercial-legal:cold-start-interview --redo
```